**Q: Am I right that assigning and unassigning a number are the only Zoom Phone Numbers endpoints that show a scope with no `:admin` or `:master` ending?**

Correct. Among the Phone Numbers endpoints in the granular OAuth scopes reference of the Zoom plugin (Anthropic's knowledge-work-plugins repository), only those two have an unsuffixed scope alongside the `:admin` and `:master` variants. "Assign a phone number to a user" is listed with `phone:write:user_number`, and "Unassign a phone number" with `phone:delete:user_number`:

```
phone:write:user_number
phone:write:user_number:admin
phone:write:user_number:master
phone:delete:user_number
phone:delete:user_number:admin
phone:delete:user_number:master
```

The other Phone Numbers endpoints, such as List phone numbers, appear only in suffixed form.